**Totally new to skills in Claude. Should I jump straight into writing my own?**

Start simple. Anthropic recommends beginning with its pre-built skills to understand how skills work before you create custom ones. Skills give Claude specialized knowledge and workflows, and the built-in set includes Excel spreadsheets, Word documents, PowerPoint presentations, and PDF creation and processing.

They're available on Free, Pro, Max, Ultra, Team, and Enterprise plans and need code execution enabled. With Code execution and file creation on, try a request such as "Create a PowerPoint presentation about Q3 results," and Claude uses the PowerPoint skill automatically. After you've seen how a request triggers a skill, move on to building one for your own workflow.